**Reading the remaining groups after the first page**

If the RBAC Groups with Claude Code managed settings do not fit on one page, a client continues by handing back a token from the response it just received. In the beta Claude Code Managed Settings API for Claude Enterprise organizations, that token is called `next_page` (string or null), and it is sent in the query parameter named `page`:

```
GET /v1/organizations/claude_code/managed_settings/rbac_groups?page=<next_page token>
```

A change in precedence order between pages yields `409`, which requires starting over from the first page.